The `Invalid signature in thinking block` error, whose text continues `... bound to a different conversation`, is the Claude API's 400 response to an edited history that is replayed with its thinking blocks. Its reach varies by model. Claude Fable 5.2, Claude Mythos 5.2, Claude Opus 5.6 and Claude Sonnet 5.6 return it on every account. Claude Fable 5.1, Claude Mythos 5.1, Claude Opus 5.5, Claude Sonnet 5.5 and Claude Haiku 5.5 return it under preserved thinking.